The developer at a real-estate brokerage invented a fake employee account so that an agent could tag every new listing in the firm's listing system. The agent serves the whole brokerage, so no real person's login fits.

Claude Managed Agents covers this case with workload authorization grants (WAG), a beta on the Claude API that organizations get by request. With WAG, an agent that doesn't act for any one user calls an OAuth-protected MCP server under its own identity. The developer adds a credential of type `wag` to a vault, the place where Managed Agents holds credentials, and references that vault when creating a session. The MCP server has to support WAG.

The brokerage's other idea, an assistant that reads one broker's email, is different. That agent acts for a specific user, so the broker's own token belongs in a vault instead.